Because an agent session holds state and keeps its transcript until the developer removes it, retention deserves a look before building on Claude Managed Agents, a beta feature of the Claude API and Claude Platform on AWS. The product falls outside zero data retention, abbreviated ZDR. A single exception is stated: Managed Agents that is self-hosted and under Legacy ZDR.